Attach a set of access named Support tools to a Slack support channel, and Claude can use it in that channel. Attach the same set to the Slack workspace, and it becomes usable workspace-wide, covering private channels as well as public ones. Claude Tag calls the named set a Bundle, and the Claude Tag API (in beta, for Claude Enterprise organizations only) calls each of these attachments a Bundle target.